**Q: Where should people's questions go on the day we announce Claude Code?**

Send them to a dedicated `#claude-code` channel. Anthropic's Claude Code communications kit, a set of draft rollout messages, recommends creating that channel before you announce and linking it in the announcement itself, so questions have one place to land.

Creating the channel is half the job. The kit also recommends a named owner for the channel for the first 48 hours, because unanswered launch-day questions kill momentum. The standard email draft has a line ready for both items: "Where to go with questions: `#claude-code`. [Owner name] is watching it this week." Replace the bracketed placeholder with the real person's name before you send it.